**Q: How good is plain vector search before I add anything clever? I'd like a number to compare against.**

The Claude Cookbook guide "Enhancing RAG with contextual retrieval" (published September 13, 2024) measured one. Its baseline retrieval-augmented generation (RAG) pipeline embedded code chunks with Voyage AI's `voyage-2` model, retrieved them by cosine similarity, and was tested on 248 queries over 9 codebases. The metric was Pass@k, which checks whether the correct "golden" chunk appears among the first k results.

| Metric | Baseline pass rate |
|---|---|
| Pass@5 | 80.92% |
| Pass@10 | 87.15% |
| Pass@20 | 90.06% |

The guide used these figures as the benchmark for judging later improvements such as Contextual Embeddings. They describe that dataset and that embedding model.